**Q: Two design questions about my Claude connector's upload tool. Where should argument validation live, and can the tool pause to ask the user which folder to use?**

Validation belongs in your own code. Check the arguments of each call, and use a validator that accepts `x-mcp-file`, the schema keyword that marks an argument taking a user's file in the experimental MCP extension `io.modelcontextprotocol/files`.

As for asking questions, don't. A tool that moves a file shouldn't return an input request, meaning a question to the user. Claude refuses an upload request (your response asking it to send the file) that also asks for other input, so leave `inputRequests` out. A destination can be an ordinary argument, such as a required `folderId` string beside `file`.